A choir-management app stopped sending a preview header last night, and its sync job for Claude's instruction folders now finds no label, no newest-revision marker, and a string comparison that never matches.

The folders are Agent Skills, and Skills API responses without `skills-2025-10-02` have different fields. Four updates bring the job in line:

1. Rename `display_title` to `display_name`.
2. Rename `latest_version` to `latest_version_id`.
3. Read `source.type`, because `source` changed from a string such as `"custom"` to an object such as `{"type": "custom"}`.
4. Replace each stored epoch-microsecond version, such as `"1759178010641129"`, with the version's `id`, such as `"skver_01AbCdEfGhIjKlMnOpQrStUv"`, or with `latest`.

For the fourth item, `GET /v1/skills/{skill_id}/versions/latest` resolves the newest version in one call. A stored ID keeps production pinned, whereas `latest` follows every new upload.